A coding agent's debug log records the `input_transformations` array once, from the first event of each streamed Claude response. When a different model takes over partway through a response, the log lacks that model's entries.

In the Claude Messages API, this array is tied to a beta header, `thinking-binding-controls-2026-08-01`. Under that header, the `Message` object in the stream's opening `message_start` event carries `input_transformations`.

The array can appear a second time. After a mid-stream server-side fallback, in which the serving model changes during the response, the final `message_delta` event carries the array again with the serving model's entries. A `message_delta` event reports top-level changes to the final `Message`. The agent's logger should read the array from `message_start`, then also check the final `message_delta` and record the serving model's entries when a fallback has occurred.